Kenji, a data engineer, finished a session in which Claude Code hit an odd configuration setting and tried a few ways of testing a pipeline. He wonders which of these experiences will count as worth remembering.

The `/revise-claude-md` command, part of the claude-md-management plugin in Anthropic's claude-plugins-official repository, begins with a step called Reflect. It puts one question to Claude: "What context was missing that would have helped Claude work more effectively?" It then lists five places to look:

- Bash commands that were used or discovered
- Code style patterns followed
- Testing approaches that worked
- Environment or configuration quirks
- Warnings or gotchas encountered

Kenji's odd setting fits the fourth item, and the testing method that succeeded fits the third. The aim is to add such context to CLAUDE.md, the project memory file, so that future Claude sessions are more effective.